**`OTEL_METRIC_EXPORT_INTERVAL` and `OTEL_LOGS_EXPORT_INTERVAL` in Claude Code**

`OTEL_METRIC_EXPORT_INTERVAL` sets how often Claude Code exports OpenTelemetry metrics, and its default is 60000. `OTEL_LOGS_EXPORT_INTERVAL` does the same for logs, with a default of 5000. Both values are in milliseconds, so the defaults correspond to one minute and five seconds. Shorter intervals help while debugging a telemetry setup and should be reset for production use.

```bash
export OTEL_METRIC_EXPORT_INTERVAL=10000
export OTEL_LOGS_EXPORT_INTERVAL=5000
```